**Turning off `permissions.blockWritesOutsideWorkingDirectories`**

`permissions.blockWritesOutsideWorkingDirectories` makes Claude Code refuse file writes outside the session's working directories. Turning it off takes two steps: remove it from every settings file that sets it, then restart Claude Code. Before v2.1.347, both refusal messages ended with `remove that setting` and didn't mention the restart.